**What's the difference between `user.tool_confirmation` and `user.custom_tool_result`? Both look like replies to a tool call.**

One is a decision and the other is a response to the call itself. In Claude Managed Agents (beta), `user.tool_confirmation` approves or denies a tool call when a permission policy requires confirmation. It covers all three kinds of call: agent tools, MCP tools, and custom tools.

`user.custom_tool_result` is specific to your own custom tools. When the agent calls one, you see an `agent.custom_tool_use` event. If that call is allowed, you respond with a `user.custom_tool_result` event. For example, with a custom order-lookup tool, `agent.custom_tool_use` tells you that the agent called it, `user.tool_confirmation` says yes or no if a policy requires that, and `user.custom_tool_result` carries your response.